**Avg $/run** is a per-repository value in the **Repository breakdown** table of Claude Code Review analytics at claude.ai/analytics/code-review. It is the estimated average cost, before credits, of the reviews that Claude posted. The value moves with the size of the repository's pull requests and with the chosen review level. Multiplying it by the number of pull requests the repository opens in a month gives an estimate of monthly spend. When **Review runs** is **After every push**, multiply again by the typical number of pushes per pull request.